**Q: My MCP server throws `-32042` when it needs the user to visit a URL, then sends `notifications/elicitation/complete`. Is that flow still valid?**

Not in the 2026-07-28 revision of the Model Context Protocol (MCP) specification. That revision removed three URL mode elicitation pieces, all introduced in 2025-11-25: the `URLElicitationRequiredError` (`-32042`), the `notifications/elicitation/complete` notification, and the `elicitationId` field of URL mode elicitation requests. In place of the error, servers return an `InputRequiredResult`, the interim result marked `resultType: "input_required"` whose `inputRequests` field carries the requests for additional information. The change came from SEP-2322, which introduced the Multi Round-Trip Requests pattern.